The Zoom plugin in Anthropic's knowledge-work-plugins GitHub repository, located at `partner-built/zoom-plugin`, includes a contact-center skill. One of that skill's reference files, `environment-variables.md`, lists the standard `.env` keys for Zoom Contact Center integrations. There are nine of them:

```
ZOOM_CLIENT_ID
ZOOM_CLIENT_SECRET
ZOOM_REDIRECT_URI
ZCC_CHAT_ENTRY_ID
ZCC_VIDEO_ENTRY_ID
ZCC_ZVA_ENTRY_ID
ZCC_CAMPAIGN_API_KEY
ZCC_WEB_API_KEY
ZCC_SCHEDULED_CALLBACK_API_KEY
```

For each key, the file records when it is required, what it is used for and where its value can be found.